An endpoint engineer at a manufacturer looks after Windows laptops, some Macs and a few Linux workstations. The company's Entra ID Conditional Access rules include device and token-protection policies, and she needs Claude sign-in to pass them.

For Claude Desktop on 3P with the Azure AI Foundry provider, she sets the managed-configuration key `inferenceFoundryAuthFlow` (since version 1.19367.0) to `broker`. This value hands Entra ID sign-in to the operating system's identity broker: Web Account Manager on Windows, Company Portal on macOS. The broker flow can satisfy Conditional Access device and token-protection policies. It also needs its redirect URIs added to the Entra ID application registration.

The Linux workstations are the exception, because `broker` does not work on Linux. The key's other two values are `device-code`, the default, and `browser`.